**What does the last response of a tool exchange look like?**

*I'm writing a test fixture for the end of a Claude Messages API tool loop and need a realistic shape.*

Here is the closing response from an exchange with `claude-opus-5-6`, returned after the request that supplied the `tool_result` (the block carrying a weather tool's output):

```json
{
  "id": "msg_018gCsTGsXkYJVqYPxTgDHBU",
  "role": "assistant",
  "content": [{ "type": "text", "text": "Bring a windbreaker, sunglasses, and water." }],
  "model": "claude-opus-5-6",
  "stop_reason": "end_turn",
  "usage": { "input_tokens": 720, "output_tokens": 41 }
}
```

Two parts matter most for your assertions. The answer sits in a `text` content block inside the `content` array, and `stop_reason` is `"end_turn"`, the value that ends the loop.